A used-car marketplace wants to know whether a rewritten prompt improves Claude's vehicle descriptions. The team has half an old scoring script, plans to write the rest, and wonders how to tell whether the finished test deserves trust.

A healthy eval for a Claude app passes checks in five areas: task design, harness design, metrics hygiene, grader design, and whether it can detect the change being tested, here the new prompt. The checks are used at three points. While building, they are construction requirements that the runner, grader and case set meet by default. For an eval that already exists, like the old script, they are the verification to run on it. Before the first full paid pass, they are run once more against what was built. This team's situation calls for all three uses.